`/fork` in Claude Code copies the current conversation into a new background session while the original keeps running. The copy starts with everything in the conversation up to that point. It also carries over the model, permission mode, effort level, and any directories or "don't ask again" permission grants you added during the session. It appears as its own row in agent view (research preview, opened with `claude agents`). With agent view turned off, `/fork` starts a forked subagent instead.